**Code Review: An Hourly Exporter for the Compliance API Activity Feed**

The submitted shell script runs at exactly 08:00:00 UTC and reads the previous hour from the Claude Compliance API Activity Feed:

```bash
curl --fail-with-body -sS -G \
  "https://api.anthropic.com/v1/compliance/activities" \
  -H "x-api-key: $ANTHROPIC_COMPLIANCE_ACCESS_KEY" \
  -H "anthropic-version: 2026-10-21" \
  --data-urlencode "created_at.gte=2026-04-20T07:00:00Z" \
  --data-urlencode "created_at.lt=2026-04-20T08:00:00Z" \
  --data-urlencode "limit=5000"
```

**Pattern: approved.** Querying bounded time ranges is window polling. It suits this exporter, which runs on a fixed timetable, uses stateless workers, and can accept replayed or overlapping windows.

**Request shape: approved.** The GET path, the `x-api-key` and `anthropic-version` headers, and the URL-encoded bounds are correct. Pairing `gte` with `lt` is also right, because the next run can reuse `08:00:00Z` as its lower bound and the hours will tile exactly.

**Timing: blocking.** At 08:00:00 the upper bound equals the present moment. An activity from 07:59:50 may not be indexed yet, and once the 09:00 run moves `created_at.gte` to 08:00, strictly tiled windows can never return it. No error would reveal the loss. Delay the run so that `created_at.lt` is at least 1 minute old. That minute is the documented indexing lag, and Security posture activities can take longer still.

**Late indexing: change requested.** Clean tiling alone cannot catch an activity that indexes after its window has been read. Start each window a few minutes earlier than the last one ended, or add a periodic pass that re-queries an older window. With either option the same activity can arrive twice, so the writer must deduplicate on `id`.